**I'm new to this space. Beyond support chat, what else does StubHub plan to do with AI?**

Anthropic's StubHub case study lists four items on the ticket marketplace's roadmap: intuitive search that understands user intent, AI-powered event discovery, dynamic pricing tools and intelligent buying assistants. These were plans when the case study was written, part of StubHub's view that AI would change how fans discover and experience live events. Timothy Addison, Engineering Org Chief of Staff at StubHub, said, "We see our collaboration with Anthropic expanding across our entire business," and added, "This is just the beginning."